**Q: Writing a switch statement for `claude_code_security_scan_project_updated` events. Full list of action values?**

There are ten. In the Compliance API activity feed (`GET /v1/compliance/activities`), the `action` field of this activity gives the state change applied to the Claude Code Security scan project identified by `scan_project_id`:

- `"archived"`
- `"billing_pause_lifted"`
- `"created"`
- `"migrated"`
- `"paused"`
- `"resumed"`
- `"settings_updated"`
- `"unarchived"`
- `"unpaused"`
- `"unspecified"`

Note that `"resumed"` and `"unpaused"` are separate values, so the switch has to match both strings. For `"settings_updated"`, the optional `updated_fields` array lists the settings that changed, such as "scan_effort"; it is empty for every other action.